Giulia deployed a chat connector for her architecture firm's agents. Short questions work, but long quiet jobs get cut off midway, and she suspects something between her server and the internet.

Her server is the HTTP version of the Managed Agents MCP server quickstart (TypeScript, anthropics/claude-quickstarts). Nothing is written to the response while the agent works. Bun, the runtime, closes a connection that has been silent for `idleTimeout` seconds, 10 by default, and proxies and load balancers do the same.

The file `src/server-http.ts` already accounts for this. It sets the transport's SSE (server-sent events) keep-alive comment to every 5 seconds and Bun's `idleTimeout` to 30, so a quiet wait survives. If a proxy in front of the deploy still cuts long calls, its own idle timeout is shorter than 5 seconds or it buffers SSE. Giulia checks those two things on her proxy.